**What happens when reranking with Claude fails**

Retrieval still yields documents if the reranking step goes wrong in the Claude Cookbook guide on retrieval augmented generation (July 2, 2024). A reply from Claude with no parsable index leads the Python code to substitute the first positions of the vector search order, limited by the requested count `k`:

```python
relevant_indices = list(range(min(k, len(results))))
```

An exception of any kind is handled differently: the error message is printed, reranking is abandoned, and the leading candidates come back unchanged.

```python
return results[:k]
```

Both safety nets belong to the function `rerank_results`.